**Q: I assumed Claude Code's cloud sessions were really just for Python and JavaScript projects. We have Java, Ruby, and some C++. Are we out of luck?**

That assumption is wrong. Besides Python and Node.js, Claude Code cloud sessions come with these toolchains pre-installed:

- **Java**: OpenJDK 21 with Maven and Gradle
- **Ruby**: versions 3.1, 3.2, and 3.3, with gem, bundler, and rbenv
- **C/C++**: GCC, Clang, cmake, ninja, and conan
- **PHP**: 8.3 with Composer
- **Go**: with module support
- **Rust**: rustc and cargo

All three of your languages are covered, so Claude has those compilers and build tools as soon as the session starts. A toolchain outside the pre-installed list has to be added with a setup script, which the cloud environment runs before Claude starts working.